**When the MCP Inspector asks for an extra permission mid-session, will the new token lose the permissions I granted earlier?**

It won't. What you are describing is step-up authorization, which happens when a request needs scopes that the current token doesn't carry. The MCP Inspector re-authorizes for the union of the scopes you hold and the scopes the request requires. The new token therefore covers everything the old one did, plus the newly required scopes.

Suppose the current token carries scopes A and B, and the server refuses a request with `403 insufficient_scope` because it needs C. The Inspector asks for A, B and C together, and the connection stays open throughout.

In the web client, each server's **Insufficient-scope response** setting can turn step-up off, in which case the `403` surfaces as an error.